**Question:** I've written a Go helper that accepts `*pagination.PageCursor[T]` for Anthropic organization list calls. Can I feed it the organization webhook list too?

**Answer:** Not as written. In the Anthropic Go SDK, the beta method `client.Beta.Organization.Webhooks.List` returns `*pagination.Page[anthropic.BetaOrganizationWebhookEndpoint]`, which uses `pagination.Page` and not `pagination.PageCursor`.

```go
var params anthropic.BetaOrganizationWebhookListParams
page, err := client.Beta.Organization.Webhooks.List(ctx, params)
```

This call sends GET /v1/organizations/webhooks and takes a context plus an `anthropic.BetaOrganizationWebhookListParams` value. Your helper does match some other beta list methods: `client.Beta.Organization.TelemetryDestinations.Workspaces.List` and `client.Beta.Organization.Apps.ProjectTagKeys.List` both return `*pagination.PageCursor` results. Webhook endpoints need code that handles the `pagination.Page` type.